After listing tag keys (the categories behind Claude Enterprise's beta project tags), an integration has three questions to answer from each result. Which values may a claude.ai project take in this category? Read `allow_any_value`. What gets sent to put a new value on the category's list? Send the `id`. What identifies the category when a project's tags are set or removed? Use the name in `key`. These are fields of the `project_tag_key` object.